**Covered Models: 30-day retention**

Covered Models are a group of models on the Claude API that require 30-day retention of conversation content, which means the customer's prompts and Claude's outputs. An organization avoids this requirement only if it qualifies to use these models with zero data retention. They are the exception to Anthropic's default, under which conversation content is not retained.